**List Skills with curl on the Claude API**

The List Skills endpoint, `GET /v1/skills`, is reached on the Claude API at `https://api.anthropic.com/v1/skills` and returns a page of skills. The curl call sends two headers: `anthropic-version` set to `2026-10-21`, and `Authorization` carrying the API key as a Bearer token read from the environment variable `ANTHROPIC_API_KEY`.

```bash
curl https://api.anthropic.com/v1/skills \
    -H 'anthropic-version: 2026-10-21' \
    -H "Authorization: Bearer $ANTHROPIC_API_KEY"
```